A QA tester is typing requests by hand to exercise her team's server. She knows that each one should say which protocol release it speaks, who is calling and what the caller supports, but she has been guessing at short key names.

For the Model Context Protocol (MCP), version 2026-07-28, that information goes in `_meta`, and the keys begin with `io.modelcontextprotocol/`. In a `tools/call` request, which executes a tool on an MCP server, `_meta` sits inside `params`. This excerpt shows an example with three keys:

```json
"_meta": {
  "io.modelcontextprotocol/protocolVersion": "2026-07-28",
  "io.modelcontextprotocol/clientInfo": {
    "name": "example-client",
    "version": "1.0.0"
  },
  "io.modelcontextprotocol/clientCapabilities": { "elicitation": {} }
}
```

The first holds the protocol version, the second gives the client's name and version, and the third lists the client's capabilities. Every request carries the protocol version and the client capabilities.